**Half-written prompts that go out too early**

Desmond writes long, careful instructions for Claude about an inventory system, and he keeps hitting Enter out of habit before he has finished. The incomplete prompt is sent. To avoid this, he drafts everything in a scratch file and pastes it in.

The Claude Code VS Code extension lets him change the sending key. `claudeCode.useCtrlEnterToSend` makes Ctrl/Cmd+Enter send prompts instead of Enter. The setting is `false` by default, which means Enter is the key that sends.

Desmond opens VS Code's settings with `Ctrl+,` (on a Mac it would be `Cmd+,`), searches for `claudeCode.useCtrlEnterToSend`, and turns it on. From then on a prompt goes out with Ctrl/Cmd+Enter, and he can compose directly in the prompt box without the scratch file.